Running the server script with the `--help` flag is the first way to confirm that a Python MCP server built with Anthropic's mcp-builder skill runs:

```
python your_server.py --help
```

A developer then confirms that imports resolve correctly, tries sample tool calls to see that they behave as expected, and checks that error scenarios are handled gracefully. These four checks form the Testing group that ends the checklist in the Python MCP Server Implementation Guide.